A tool definition in the Claude Messages API is a block of JSON that tells Claude a tool exists. The developer sends it in the `tools` list of each request. It has four parts:

- `name`: what Claude calls the tool by.
- `description`: plain text that the developer writes and Claude reads.
- `input_schema`: the tool's parameters, in JSON Schema.
- `input_examples`: samples of good input.

The last part, `input_examples`, is optional.